An engineer investigating caching on Vertex AI or Amazon Bedrock cannot use Claude's diagnostic feature for it, since neither platform supports it. On Microsoft Foundry or Claude Platform on AWS its status is unverified, which calls for a test before relying on it. Only the first-party Claude API is confirmed: there it is GA, takes no beta header, and is switched on by including the `diagnostics` object. The feature is called cache diagnostics.